**Design note: automated testing of a desktop application with Claude**

*Goal.* Claude operates an invoicing application's windows during nightly tests, using the computer use tool for screenshots, clicks, and typing.

*API surface.* Claude Managed Agents was ruled out first, because the computer use tool is not available there. The harness sends requests to `/v1/messages` on the Messages API with the `computer` toolset.

*Platform and model.* The harness runs on the Claude API with Claude Opus 5.5. The same model list holds on Claude Models on Google Cloud, whether Anthropic managed or Google managed, and on Microsoft Foundry (hosted on Anthropic). Computer use is available on all four for these models:

- Claude Fable 5.2, 5.1, and 5
- Claude Mythos 5.2, 5.1, and 5
- Claude Opus 5.6, 5.5, 5, and 4.8
- Claude Sonnet 5.6, 5.5, and 5
- Claude Haiku 5.5

Claude Opus 4.7, Opus 4.6, Opus 4.5, Sonnet 4.6, and Haiku 4.5 have it in beta on those platforms. On the Claude API, Claude Opus 5.5 accepts only `computer_toolset_20260801` and returns a 400 error for earlier tool versions.

*Loop ownership.* The Python SDK's computer toolset class, which is in beta and also exists in the TypeScript SDK, was chosen. The team can begin from a partner's driver or write one in Python, and it will write its own. The SDK runs the loop, along with the approval callback that the team passes in.

*Reference material.* The `anthropics/claude-quickstarts` repository on GitHub holds a complete Docker-based implementation in its `computer-use-demo` directory, which the team will read before writing the driver.